A `pull_request` run triggered from a fork can satisfy a Claude federation rule whose GitHub Actions subject pattern is `repo:my-org/my-repo:*`. When that rule has the `org:admin` scope, opening a pull request is all someone needs to mint an organization-admin token. The remedy is to name a protected branch, as in `repo:my-org/my-repo:ref:refs/heads/main`. The Workload Identity Federation rule field involved is `subject_prefix`, which matches exactly unless its value ends in `*`.